A program manager looks at a study that picks an aluminum frame and asks, "Would this still come first if we cared more about cost than about weight?" She suspects that a different set of priorities might change the answer.

The decision memo of the trade-study-report skill in Claude for Manufacturing is built to contain that answer. It always includes a sensitivity finding, prepared according to the skill's `sensitivity-analysis.md` reference. The finding says that the result is stable, or that it is fragile, and in the fragile case it gives the weighting at which the result flips. A weighting is the set of importance values applied to the criteria to produce each option's weighted total. The section is marked "always present," so it appears for a stable result as well, and she can read directly whether the frame's win depends on the stated weights.